**Q: Is fal Agent just another name for fal's platform?**

No, the two are separate layers. fal is the underlying generative media platform for creating and scaling AI image, video, audio, and 3D applications. fal Agent is a creative agent built on top of that platform, and it is powered by Claude. According to fal's Claude Marketplace listing, the agent has access to leading generative media models, which it reaches through fal's API. The same listing introduces fal Agent with the phrase "your AI creative partner," for generating, editing, and transforming images, videos, audio, and 3D assets.